**Q: Is there a way to find out how good Claude Code's `/code-review` actually is on my own repository? I'd like evidence before I trust it.**

Yes, run the `/eval-builder` command in Claude Code. It builds an eval, which is a test that runs `/code-review` on old pull requests taken from your Git history and checks whether the review would have caught the bugs in them. You see which of your repository's past bugs `/code-review` misses, and `/eval-builder` then helps you write rules in `REVIEW.md` so that the review catches more of them.

The command is in public beta. It needs a Claude subscription and Claude Code v2.1.346 or later, and it doesn't work with API keys.